**Q: Scripts in `.git/hooks` stopped firing for commits made from our `post-session` hook after we upgraded the Claude Code self-hosted runner. Bug?**

It's intended from v2.1.280. In `checkout` and `post-session` hooks, `core.hooksPath` is `/dev/null` unless you supply a value, so git skips `.git/hooks` and any hooks directory named in `~/.gitconfig`. Supply one in the runner's environment (the path is an example):

```bash
export GIT_CONFIG_COUNT=1
export GIT_CONFIG_KEY_0=core.hooksPath
export GIT_CONFIG_VALUE_0=/etc/claude/git-hooks
```

The runner also reads `core.hooksPath` from the system git configuration, but uses it only when the runner's user can't write that file, the directory it names, or the hook files inside. An ignored value is named, with the reason, on a `[runner:warn]` line at startup. Self-hosted environments are in public beta on Team and Enterprise plans.